**One shared type for every `organization_id` field: safe?**

*Code review question. A teammate declared a single `OrgId` type for the Compliance API client and reuses it wherever that field name occurs.*

It isn't safe if the type assumes one format, because the name carries two. Activity Feed, chat, and project records hold an `org_`-prefixed value in `organization_id`. The Effective organization settings response holds a bare UUID there, the same value as `uuid` from List organizations.

On chat and project records, `organization_id` is also deprecated, and `organization_uuid` is the field to read. The habit your teammate brought along is understandable, since most other Anthropic APIs identify organizations with the `org_`-prefixed form. The settings response is where that habit breaks.